**Briefing for product managers who run launch-review without being lawyers**

Anthropic's claude-for-legal GitHub repository includes a product-legal plugin whose launch-review skill produces a legal review of a planned launch. A product manager whose role in the plugin config is Non-lawyer will meet several safeguards, and each has a stated reason.

The first concerns clearance. Before giving a "Clear to ship" or "Ship with conditions" call, Claude is instructed to ask whether you have gone over the launch with an attorney, and to wait for an explicit yes. The skill explains that clearing a launch is a legal act, because once the product ships the company is committed to the legal posture written down in the review.

If you have no lawyer to turn to, the skill recommends your professional regulator's referral service as the fastest starting point. It lists the state bar for the US, the SRA or Bar Standards Board for England & Wales, and the Law Society for Scotland, Northern Ireland, Ireland, Canada and Australia, and otherwise your jurisdiction's equivalent.

The second safeguard concerns where the memo goes. The full review is privileged, and the skill warns that pasting it into a Jira or Linear ticket widely shared with engineers, PMs and other non-legal staff may waive that privilege. Do not put the full memo in such a ticket. The skill supplies a separate redacted comment for the tracker.

The third explains why that comment may read tersely. Conditions in it are phrased as actions, and any wording that would reveal the underlying legal theory is rewritten. In the skill's own example, "retaliation risk" becomes "route to GC before term date."